Set to `basic`, the VS Code option `python.analysis.typeCheckingMode` makes type errors visible in code written with the Anthropic Python SDK, which helps you catch bugs earlier. It builds on the SDK's typed requests and responses (`TypedDict` parameters and Pydantic models), the same types that supply auto-complete and documentation inside the editor.